`claude-fable-5-2` names Claude Fable 5.2 in the `model` value of a Messages API request, and `claude-mythos-5-2` names Claude Mythos 5.2. These Python lines show two migration paths:

```python
model = "claude-opus-5"  # Before
model = "claude-fable-5-2"  # After
```

```python
model = "claude-mythos-5"  # Before
model = "claude-mythos-5-2"  # After
```

Claude Mythos 5.2 is available only to organizations verified through Anthropic's verification programs, so confirm access before changing that ID.